**Editing a memory without clobbering another writer**

Between reading a memory and saving a correction, another writer may change the same memory. Claude Managed Agents memory stores (beta, able to be shared by several sessions) handle this with optimistic concurrency, meaning the edit carries the hash of the content you read and is checked against the stored hash. That hash travels in a `content_sha256` precondition on the Python `memories.update` call:

```python
# mem was read earlier from store
client.beta.memory_stores.memories.update(
    memory_id=mem.id,
    memory_store_id=store.id,
    content="Always use tabs, not spaces.",
    precondition={"type": "content_sha256", "content_sha256": mem.content_sha256},
)
```